**Q: I've been using a different AI assistant for ages. Is there any way to bring what it knows about me over to Claude, or do I start from zero?**

You don't have to start from zero. Anthropic offers a memory import feature for Claude, presented on its page "Switch to Claude without starting over" at claude.com/import-memory. The feature carries your preferences and context from other AI providers into Claude. Anthropic describes the result this way: "With one copy-paste, Claude updates its memory and picks up right where you left off." In practice, you gather your context from the other provider using a prompt that Anthropic supplies, then paste what comes back into Claude's memory settings.